**`memories` and `memory_versions` inside a memory store**

`memory_stores.memories` and `memory_stores.memory_versions` are the two resources nested in a Claude Managed Agents (beta) memory store. In Python and TypeScript, memories have `create`, `retrieve`, `update`, `list` and `delete`, without archive. Memory versions have `list`, `retrieve` and `redact`, with neither delete nor archive. The Go SDK uses `MemoryStores.Memories` and `MemoryStores.MemoryVersions`.

```
Python / TypeScript
client.beta.memory_stores.memories.create / retrieve / update / list / delete
client.beta.memory_stores.memory_versions.list / retrieve / redact

Go
client.Beta.MemoryStores.Memories.New / Get / Update / List / Delete
client.Beta.MemoryStores.MemoryVersions.List / Get / Redact
```